Keeping institutional knowledge in a form that machines can read is the job of versioned CLAUDE.md files and skills, which sit alongside AI-generated tests and code. Verification changes as well: rather than waiting for a QA gate at a stage boundary, evals run continuously throughout implementation. The first of these shifts defines the Build stage and the second defines the Test stage in "The AI-native SDLC playbook", Anthropic's guide to the software development lifecycle dated August 21, 2026.